Connecting a function to DynamoDB, SQS, Kinesis or Kafka as an event source, tuning its performance, mitigating cold starts and observing it through CloudWatch and X-Ray all fall under a single skill for Claude, as does initializing the project in the first place. This full-lifecycle coverage belongs to the AWS Lambda skill, the core of the three skills in the AWS Serverless plugin from the Claude plugin marketplace.